`Programs.Efs` in C# and Go, written `programs.efs` in other languages, is the user profile field that a platform on Claude Platform reads to confirm that Enterprise Frontier Safeguards (EFS) has ended for a customer. The platform retrieves the profile after removing the eligibility mark, and the field usually empties within seconds. The empty value depends on the language:

- Default form: `null`
- Python and Rust: `None`
- Ruby: `nil`
- Java: `Optional.empty()`

A value still present after 10 minutes calls for contacting the Anthropic account team.